A garden-planning assistant written in Python has a summary request running on another thread. Its developer can't decide where in the turn loop to collect the result, and his older code overwrote the entire history with the summary.

In background compaction (Claude Platform beta, header `compact-2026-09-04`, select models), the check belongs at the top of every turn. If the pending request has finished, the swap happens before that turn's request is sent:

```python
if pending is not None and pending.done():
    summary = pending.result()
    if summary.stop_reason == "compaction":
        history[:sent] = [{"role": "assistant", "content": summary.content}]
    pending = None
```

`pending` is the `Future` for the compaction request, and `sent` is the number of messages it held. The ordinary compaction loop replaces the whole history with the returned message. The slice `history[:sent]` instead replaces only the summarized messages at the front and preserves everything appended since.